The `exam-forecast` skill of the law-student plugin, in Anthropic's claude-for-legal repository, tells Claude to save each forecast to this path, with the class name and the date filled in:

```
~/.claude/plugins/config/claude-for-legal/law-student/exam-forecasts/[class]/forecast-[YYYY-MM-DD].md
```

The forecast is versioned. If the student obtains another past exam partway through the semester, the skill is re-run and the new result is appended.